Creating, reading, changing, deleting, listing and handing over a Zoom Team Chat shared space each have a granular OAuth scope, and each scope comes in a plain form and an `:admin` form. The Zoom plugin's scopes reference in Anthropic's knowledge-work-plugins repository gives the plain forms as shown here.

| Endpoint | Scope |
|---|---|
| Create a shared space | `team_chat:write:shared_space` |
| Get a shared space | `team_chat:read:shared_space` |
| Update shared space settings | `team_chat:update:shared_space` |
| Delete a shared space | `team_chat:delete:shared_space` |
| List shared spaces | `team_chat:read:list_shared_spaces` |
| Transfer shared space ownership | `team_chat:update:shared_space_owner` |